**Q: I assumed `betaZodTool` only takes name, schema, description and run. To set `strict` or `cache_control`, do I need to fall back to a raw tool definition?**

That assumption is too narrow. In the Anthropic TypeScript SDK, the beta helpers `betaZodTool`, `betaStandardSchemaTool` and `betaTool` accept every other field of the tool definition alongside `name`, `inputSchema`, `description` and `run`. Write each extra field with the name it has in the API, and the helper sends it as given:

```ts
const weatherTool = betaZodTool({
  name: 'get_weather',
  inputSchema: z.object({ location: z.string() }),
  description: 'Get the current weather in a given location',
  strict: true,
  cache_control: { type: 'ephemeral' },
  run: async (input) => `The weather in ${input.location} is 72°F`,
});
```

Note the spelling: it is `cache_control`, the API's name, even though it sits next to the camelCase `inputSchema`.